The `shared_space` scopes cover Zoom Team Chat shared spaces as a whole. According to the granular OAuth scopes reference in the Zoom plugin (Anthropic's knowledge-work-plugins repository), `team_chat:write:shared_space` creates a space, `team_chat:read:shared_space` gets one, `team_chat:update:shared_space` updates its settings and `team_chat:delete:shared_space` deletes it. Listing spaces uses `team_chat:read:list_shared_spaces`, and transferring ownership uses `team_chat:update:shared_space_owner`. All six are also listed with an `:admin` suffix, such as `team_chat:write:shared_space:admin`.